With the Models API, developers on Claude Platform can query a model's limits and capabilities programmatically. Claude Sonnet 5, whose Claude API model ID is `claude-sonnet-5`, is one model that can be queried this way. A script that needs such details about Claude Sonnet 5 can ask for them directly, with no person reading a specification table and typing the values in.